**How do I know a self-hosted Claude Managed Agents upgrade actually worked?**

*The new release is deployed. When can I let clients back in?*

Test it with real work: start a session and ask the agent to run a command. The check is the same on Kubernetes and Docker Compose.

If the command runs, your clients can resume sending messages. After that, complete any changes you had to postpone until the upgrade was done, for example replacing exposed secrets.

If the release fails to start, or the agent's command doesn't run, troubleshoot the upgrade first. Roll back when you can't fix the cause. A rollback might involve restoring the database backup, because the schema migration is irreversible, and a restore loses everything written after that backup was taken.